**Q: I handle technology for a US school district. What does the district version of Claude for Teachers give us for account management and terms?**

Anthropic's Claude for Teachers plan for US K-12 schools and districts is free, and it extends Claude for Teachers to every educator on your school or district domain. Accounts are centrally managed and come with enterprise-level features like role-based access controls and single sign-on (SSO), so educators work under accounts that the school or district manages. On the contractual side, the plan includes K-12 terms and a student data privacy agreement. It also states that models are never trained on your conversations. Extra usage limits apply, and Anthropic can change prices and plans at its discretion.